**Decision guide: are Claude Managed Agents session threads available and suitable for your project?**

Session threads are the per-agent threads of a multiagent session in Claude Managed Agents. Four checks settle whether they fit a project.

**1. Platform.** Session threads are offered on the Claude API, Amazon Bedrock, Claude Platform on AWS, and Claude Models on Google Cloud (Anthropic managed). A project on any of these four can use them.

**2. Release status.** The feature is in beta on every model. Within Managed Agents it is always on, and requests need the beta header `managed-agents-2026-04-01`.

**3. Data retention.** Session threads aren't eligible for zero data retention (ZDR). One exception exists: self-hosted Managed Agents under Legacy ZDR. A session is a stateful resource, and its transcript stays stored until you delete it.

**4. HIPAA.** Managed Agents isn't eligible for HIPAA. That status extends to every Managed Agents sub-feature, so session threads share it. The data handling status applies to three endpoints:

| Endpoint | ZDR | HIPAA |
| --- | --- | --- |
| `/v1/agents` | Not eligible, apart from the exception above | Not eligible |
| `/v1/sessions` | Not eligible, apart from the exception above | Not eligible |
| `/v1/environments` | Not eligible, apart from the exception above | Not eligible |

Self-hosting also affects client code. A simple confirmation handler loops over the IDs in `stop_reason.event_ids` (the pending events of a thread that waits on your client) and sends a `user.tool_confirmation` with `"result": "allow"` for each. That pattern is only for sessions without custom tools that don't run in a self-hosted sandbox.